The MCP Registry Moderation Policy lists malware among the things that get a Model Context Protocol (MCP) server removed from the official MCP Registry, which is in preview. The rule holds regardless of intentions, so the publisher's reason for including the malware does not change the outcome. Because the registry makes no guarantees about moderation, consumers should still assume that a server containing malware may be present and not yet removed.